**Moved to a self-hosted sandbox: how do deliverables reach me now?**

*On cloud environments my agent saved to `/mnt/session/outputs/` and I pulled results through the Files API. I switched the environment to `config: {type: "self_hosted"}` and expected the same flow.*

That flow doesn't carry over. A self-hosted sandbox in Claude Managed Agents (beta) runs tool execution in a container you control. It has no `/mnt/session/outputs/` directory, and its worker, the process that polls outbound for work, doesn't upload deliverables.

Handle outputs yourself in two steps. First, choose an output directory under the working directory and name it by its full path in the agent's system prompt, so the agent knows where to save results. Second, collect the files from that directory with your own code.